`clear_thinking_20251015` is the thinking block clearing strategy of context editing, a Claude API feature in beta under the header `context-management-2025-06-27`. It manages `thinking` blocks from earlier assistant turns and puts thinking preservation under the developer's control. Retaining more blocks maintains continuity of reasoning across the conversation. Clearing them more aggressively frees up context space.